**The memory toolset in a Bedrock agent's tools**

The memory toolset, identified as `memory_toolset_20261030`, is what gives an agent memory in Claude Managed Agents on Amazon Bedrock (beta). You add it to the agent's tools. On this platform a memory store isn't mounted as a directory, which is a difference from the Claude API guide on agent memory. Check the toolset's permission policy before relying on it: the default, `always_allow`, runs calls without approval, and that includes deletes.